**What view of a webpage does Claude get through the browser use tool: pixels, page structure, or both?**

Both. The browser use tool on Claude Platform, declared as `browser_toolset_20260801` in a Messages API request, gives a supported model such as claude-opus-5-6 two ways into a page. One is structural: the accessibility tree, individual elements, forms, and tabs. The other is visual: screenshots and coordinates within the viewport. With these, Claude navigates to webpages, reads them, and interacts with them.

The browser itself belongs to you. Your application runs it and carries out each action that Claude requests. Because the pages are live, treat everything they supply as untrusted input, and expect Claude's actions to have real effects.